An OpenAPI spec already defines what an episode record looks like at a podcast hosting service. Its Ruby developer wants Claude's episode summaries in that same shape, without restating it as a Ruby type.

Structured outputs on the Claude API make the response follow a JSON schema, and the Claude Ruby SDK takes a raw schema as an ordinary hash. It sits under `output_config`, then `format`, next to `type: "json_schema"`. Before sending, he removes keywords that aren't part of JSON Schema, such as OpenAPI's `nullable`. He also drops unsupported features, which return a 400 error, and sets `additionalProperties` to `false` on every object.

```ruby
client = Anthropic::Client.new

response = client.messages.create(
  model: Anthropic::Model::CLAUDE_OPUS_5_6,
  max_tokens: 1024,
  messages: [{ role: "user", content: "Summarize: Ana interviews a beekeeper about winter hives." }],
  output_config: {
    format: {
      type: "json_schema",
      schema: {
        type: "object",
        properties: {
          host: { type: "string" },
          summary: { type: "string" }
        },
        required: ["host", "summary"],
        additionalProperties: false
      }
    }
  }
)
```